**Q: I'm new to Claude Code. The spinner says "API error" followed by a countdown and an attempt number, but it doesn't say what went wrong. Is it hiding something?**

The reason is only delayed. When Claude Code retries a failed request, the spinner shows an error label followed by a countdown in the form `retrying in Ns · attempt x/y`. For most errors the label starts as the generic `API error` and names the specific reason from the third attempt. If the environment variable `CLAUDE_CODE_MAX_RETRIES`, which sets the number of retry attempts, allows fewer than three, the reason appears on the final attempt instead. Two situations skip the generic label: when your network is down or you have hit your plan's usage limit, Claude Code names the reason right away.